The Early Reachability Audit in the Claude Security plugin for Claude Code checks reachability ordering, not protocol conformance. For each message or input type, it compares when the implementation processes the input against when the required ordering permits it. The audit, which is stage 2 of the attack-surface-analysis pipeline, makes no broader claims about whether the program complies with its protocol.